**How a changed Managed Agents agent gets a new version**

Changing an agent's definition in Claude Managed Agents adds a version to that agent. To learn which version your edit created, read `version` on the object that comes back from the call. That call, in the `beta` namespace of the Anthropic Python SDK, is `client.beta.agents.update`. This example assumes `agent` is an agent you created or retrieved, and it prints the version before and after a system prompt change.

```python
from anthropic import Anthropic

client = Anthropic()

print(agent.version)
updated = client.beta.agents.update(
    agent.id,
    version=agent.version,
    system="You navigate GitHub repositories. Be terse.",
)
print(updated.version)
```